**Making a deck narration cover every number**

A text version of a slide deck is complete only when each figure and visual element on each page has been written out. One way to ask `claude-sonnet-5-5` for that through the Claude API is to give it a reason: part of the audience is vision-impaired, and a number left unspoken is a number they never learn. Pair that reason with a request for "excruciating detail for each page". Both devices appear in the Claude Cookbook's slide deck narration prompt.